**Q: After we migrate Claude Desktop to the Enterprise Admin Console, will users get a prompt before their imported scheduled tasks run in Auto mode?**

They won't. A migrated scheduled task that was turned on and arrives set to **Auto** starts in Auto mode at its next scheduled time, and Claude Desktop doesn't ask the user first.

To stop that, act before users sign in. Under **Organization settings > Desktop 3P**, open the **Capabilities** page and turn off **Allow Auto mode** (`autoModeEnabled`). Turn it off as well in any permission policy that enables it. Be aware of the scope: this change disables Auto mode for every session and task, not only for the migrated scheduled tasks.